**Q: My recording callback in the Zoom Video SDK for Windows gets a null pointer for its second argument. What did I break?**

Nothing is broken. The second argument of `onCloudRecordingStatus` is the `IZoomVideoSDKRecordingConsentHandler*`, the object used to accept or decline recording consent. The cloud recording guide in the partner-built Zoom plugin (anthropics/knowledge-work-plugins) says a NULL handler is normal: it means consent is not required for that session, since not all sessions require it. Your code should test the pointer before using it. The plugin's example checks `if (handler)` before calling `accept()` or `decline()`, as in its `RecordingManager` wrapper:

```cpp
// Handle consent if required
if (handler) {
    // Automatically accept recording consent
    // In production, you may want to prompt the user
    handler->accept();
    std::cout << "Recording consent accepted" << std::endl;
}
```